**How to keep the OpenShell policy advisor guide matched to your OpenShell release**

This applies to the `openshell-policy` quickstart in Anthropic's claude-quickstarts repository (`managed-agents/self-hosted-sandboxes/openshell-policy`), whose sandbox image ships NVIDIA OpenShell's policy advisor guide.

1. **Find the files.** The guide consists of two files in the quickstart's `sandbox/openshell-skills` directory. As shipped, they are unmodified copies from OpenShell v0.1.2.

2. **Know where they end up.** The sandbox image copies both files to `/etc/openshell/skills/`. That is the path where OpenShell's supervisor would put them itself, but with the 0.1.2 docker driver the workload cannot be written to, so the image does the job instead.

3. **Check which release you run.** The quickstart's instruction is to replace the two files with the same files from the OpenShell release you run. The v0.1.2 copies came from `crates/openshell-supervisor-process/src/skills` in NVIDIA's OpenShell repository on GitHub.

4. **Know the licensing of the shipped copies.** The files carry the notice Copyright (c) 2025-2026 NVIDIA CORPORATION & AFFILIATES and are under the Apache License 2.0. Beside them sits a `LICENSE` file with the license, and the project root has a `NOTICE` file.